A warehouse inventory agent usually finishes cleanly, but once in a long while its loop ends early with output that doesn't fit the schema the developer supplied. The agent is built on the tool runner, the beta Claude SDK helper that executes tools and repeats Messages API requests.

In rare cases a response might not match its schema. On models later than Claude 5.5, the stop reason `schema_enforcement_failed` can report this. When the tool runner meets that stop reason it exits the loop, unless the developer's code changes the messages during that turn. There is a second way the failure can show up: with a JSON output format, the runner can raise a parse error instead. The inventory agent should therefore inspect the stop reason of the final message and, if it uses a JSON output format, also be ready for a parse error.